**Was the tool slow, or was it waiting for permission?**

A tool call that looks long in a Claude Agent SDK run may have spent its time waiting for permission rather than doing work. The OpenTelemetry trace (a beta feature whose span names may change) separates the two. Time spent on the permission wait is recorded in `claude_code.tool.blocked_on_user`, while the actual run of the tool is recorded in `claude_code.tool.execution`. Both are children of the span for the whole invocation, `claude_code.tool`.